Reviewing failures, Nadia notices something odd: her refund agent has a stronger model available to ask, yet its wrong answers come from cases where it never asked. This is a pitfall of the Claude API advisor tool (beta flag `advisor-tool-2026-03-01`), in which a cheaper driver model chooses when to consult a more capable advisor. The driver may decide a borderline case on its own.

The Claude Cookbook cost optimization guide (August 9, 2026) saw this in a ten-claim insurance eval, where Haiku and low-effort Sonnet drivers had an Opus advisor. Claims the drivers consulted on came back correct. The misses were borderline escalation cases that they decided without asking. Recognizing a hard case demands the judgment the driver lacks, so Nadia looks for a cheap signal, such as an amount threshold, to gate the consult.